**Q: We've parsed JSON out of model prose for years. Why would we switch to structured outputs for Claude Sonnet 5.5, and what do we give up?**

Switch wherever structured outputs are available, because your parser becomes unnecessary. The response text from Claude Sonnet 5.5 is then JSON that already matches the schema you supplied.

What you give up is room to reason in the visible text. The response holds only the JSON, so the model's thinking is the sole place it can work a problem out. On tasks that take several steps, such as applying a discount rule across an order, Claude Sonnet 5.5 often skips thinking, particularly at `low` and `medium` effort, and it can be less accurate when it does. With adaptive thinking, asking it in the system prompt to think first helps keep accuracy high.